`/dataviz [request]` is a skill bundled with Claude Code that supplies design guidance for charts, graphs, and dashboards. Under it, Claude picks the chart form that suits the data, assigns color by role, and applies mark, interaction, and accessibility rules. A script bundled with the skill validates the palette for colorblind safety and contrast. The palette it uses is a brand-neutral placeholder, which you replace with your own colors.

```
/dataviz a dashboard of weekly signups by region
```